`browser_use_demo/tools/coordinate_scaling.py` implements automatic coordinate scaling in Anthropic's claude-quickstarts `browser-use-demo`. The demo fixes the browser viewport at 1920x1080, a 16:9 aspect ratio. Its README, which lists the Claude 4.5 models (`claude-sonnet-4-5-20250929`, `claude-opus-4-5-20251101`, `claude-haiku-4-5-20251001`) as compatible, states that Claude processes 16:9 screenshots at 1456x819 pixels. The browser tool therefore scales coordinates from 1456x819 to 1920x1080, so that clicks and interactions happen at the correct locations.